The `claude_code` preset for `system_prompt` turns on the Claude Code system prompt in the Claude Agent SDK for Python. Version 0.1.0 stopped including that prompt by default, a breaking change made to give developers full control over agent behavior. An application that wanted the Claude Code prompt after that release had to request it explicitly:

```python
system_prompt={"type": "preset", "preset": "claude_code"}
```